**How long will the eval take?**

Guessing the duration of a Claude eval is ruled out; the answer has to come from a measurement. Time the trial run, called the pilot, from start to finish, then multiply by the ratio of total cases to pilot cases. As an illustration, a 3-minute pilot on 5 cases implies 30 minutes for 50 cases. This is the wall-clock estimate for the full run:

```
(pilot wall-clock) × (N cases / M pilot cases)
```